Penetration-test findings pile up faster than a consultancy's analysts can write them up, so a developer there builds a report-drafting tool on Claude through Amazon Bedrock. The firm is adopting Anthropic's enterprise safeguards, and the analysts also want the verification program for cyber work. The developer figures that finishing the first project takes care of the second.

That shouldn't be taken for granted. The safeguards are Enterprise Frontier Safeguards (EFS), in beta on Amazon Bedrock, and the program is the Cyber Verification Program. The program has needs of its own on Bedrock, and an organization that wants to use it alongside EFS should check what it requires on that platform.

The developer should track two pieces of work: setting up EFS through AWS by following AWS's setup guide, and looking up the Cyber Verification Program's requirements for Amazon Bedrock specifically.